Halfway through planning a destination ceremony, wedding planner Ifeoma has found a promising hotel through Claude. She now wants its photos, then its prices, then its reviews, and she worries that each new question might return results for a different property with a similar name.

The Tripadvisor plugin for Claude addresses this through identifiers. Its tools operate on specific Tripadvisor location or hotel IDs, which are the values that point to a particular place or property in the Tripadvisor hotels data. The plugin's listing says follow-up requests should re-use these identifiers to refine results accurately. For Ifeoma's planning, that guidance means the ID of the hotel she found is the one to carry into the later requests for photos, pricing and reviews, so that each refinement concerns the same property.